Sam edits an internal engineering newsletter and is assembling a timeline of how the Model Context Protocol (MCP) community organized itself. One line, about when the people working on connection and delivery behavior got a formal mandate, still has a question mark where the date should be.

That line concerns the MCP Transports Working Group, which evolves MCP transport bindings and transport-adjacent protocol architecture. Its charter, the document that sets the group's mission, scope and decision rights, carries a changelog, and the earliest entry is "Initial charter", dated 2026-08-23. Sam fills in 2026-08-23 and labels it as the date of the initial charter. A later changelog entry, dated 2026-11-06, concerned the group's leads, so Sam keeps the two dates on separate lines.